A disk that fills up on a host running the anthropics/claude-quickstarts self-hosted sandbox demos may be holding leftover session storage. Sessions get their own Docker volumes for `/workspace`, and nothing deletes them automatically. Freeing the space means running `docker volume rm` on the volumes of sessions that are dead. They can be recognized by their names, which match `shs-ws-*` or `shs-mem-ws-*`.